Databricks Genie is a natural language interface that turns plain English questions into SQL queries against an organization's data. It reads metadata about tables and columns to understand business terminology and produce an appropriate query. With Claude's Databricks integration, a user can ask Claude "What was our revenue growth last quarter?" and Claude uses Genie to generate the query and execute it. The user does not have to write the SQL.